Retries need an upper bound, and the truncation pattern for the Claude API's tool runner (beta) in PHP and Java uses 8192 tokens. From an initial 1024, each cut-off response leads to the smaller of twice the current limit and that ceiling. At the ceiling, the code breaks and keeps the truncated answer. Below it, the setter drops the partial message and the turn is retried: `setNextParams()` in Java, `setMessagesParams()` in PHP.

```php
use Anthropic\Beta\Messages\BetaStopReason;

foreach ($runner as $message) {
    if ($message->stopReason === BetaStopReason::MAX_TOKENS->value) {
        $current = $runner->getParams()['maxTokens'];
        if ($current >= 8192) {
            break;
        }
        $runner->setMessagesParams(['maxTokens' => min($current * 2, 8192)]);
    }
}
```